# Design note: a read-only reviewer subagent in the TypeScript Claude Agent SDK

**Goal.** The main agent delegates documentation review to a non-fork subagent, meaning a separate agent instance that starts with a fresh conversation. The reviewer should read files only and should start without our CLAUDE.md instructions.

```typescript
const options = {
  allowedTools: ["Read", "Grep", "Agent"],
  agents: {
    "doc-reviewer": {
      description: "Reviews documentation for accuracy and clarity.",
      prompt: "You review documentation and report problems.",
      tools: ["Read", "Grep"],
      omitClaudeMd: true,
      effort: "low"
    }
  }
};
```

**Tool set.** We list `tools` explicitly, since an `AgentDefinition` without it inherits every tool available to subagents. The list controls availability only. Naming a tool there does not pre-approve it, which is why `Read` and `Grep` also appear in the query's `allowedTools`, the list of auto-approved tools.

**Permissions and effort.** `permissionMode` would set the permission mode for tool execution within this agent, but the subagent inheritance rules decide when it applies. We leave it unset. For `effort`, the choices are `'low'`, `'medium'`, `'high'`, `'xhigh'`, `'max'` or a number, and we start at `'low'`.

**Starting context.** A non-fork subagent normally receives its own `prompt`, the Agent tool's prompt, its tool definitions (filtered for background runs), the main session's extended thinking configuration, and the project CLAUDE.md loaded via `settingSources`. Setting `omitClaudeMd` drops the user, project and local CLAUDE.md files from that initial context.

**Limits of `omitClaudeMd`.** Managed policy files still load. The flag has no effect when the agent runs as the main thread agent. It needs TypeScript Agent SDK v0.3.271 or later, and a Python port could not use it, because the Python `AgentDefinition` doesn't have the field.